**Five assumptions about schema-bound responses that fail on Claude Opus 5.6**

Structured outputs constrain a JSON response to a schema, and strict tool use does the same for tool inputs. Response-reading code often rests on beliefs that Claude Opus 5.6 doesn't honor.

**"A response that arrives is usable."** Inspect the stop reason before the content. A JSON output is usable only at `end_turn`, and tool calls should run only at `tool_use`.

**"I already handle every stop reason."** In rare cases Claude Opus 5.6 produces a response that misses the schema, and it can stop with `schema_enforcement_failed`. Claude Opus 5.5, 5, 4.8, 4.7, 4.6, 4.5, 4.1, Claude Sonnet 5.5 and Sonnet 5 don't return that value, so code written for them needs a new branch and the latest SDK version. Throw the response away and retry, with a cap on attempts. Amazon Bedrock reports the mismatch as an error instead.

**"Enough retries will succeed."** Suppose the schema requires a tracking number and the customer email has none. Claude Opus 5.6 can invent one or miss the schema, and another attempt might not change that. Make the field optional or let it be `null`. Whenever the prompt requests `null`, the schema must accept it.

**"The JSON is in the first `text` block."** An earlier block can contain unfinished JSON. The last `text` block is the one to parse. In Python and TypeScript, `client.messages.parse()` can raise a JSON error, so wrap it in error handling.

**"Fields follow schema order."** Optional fields can appear in any order, and so can all fields of a strict tool's input. Look values up by key.